Can a client confirm that a project was deleted by requesting it from the Claude Compliance API and seeing a 404? Not for every kind of project. The API leaves some projects out of what it returns, so a project and its files may still exist even though the request reports nothing found. The limitation applies to projects in the new projects experience.